**Q: Wiring Claude's cloud clients into our PHP dependency injection container. Can I register them all as plain constructors?**

Only half of them. The Anthropic PHP SDK's six platform clients split into two construction patterns.

Created with `new` and named arguments:
- `Anthropic\Bedrock\MantleClient` (`awsRegion: ...`)
- `Anthropic\Aws\Client`, beta (`workspaceId: ...`)
- `Anthropic\GoogleCloud\Client`, beta (`workspaceId: ...`)

Created with static constructors:
- `Anthropic\Vertex\Client` (`::fromEnvironment()`)
- `Anthropic\Bedrock\Client` (`::fromEnvironment()` or `::withCredentials()`)
- `Anthropic\Foundry\Client` (`::withCredentials()`)

Register the first group as constructor calls, and have the container call the static method for the second group. The two Bedrock classes share a namespace but fall in different groups.